# How to pre-warm a repository clone for a Claude Code self-hosted runner

Cloning a large repository can take up most of a session's startup time on a Claude Code self-hosted runner, the process that executes cloud sessions inside your network (public beta, Team and Enterprise plans). A pre-warmed checkout avoids that cold clone: you place a clone where the runner would keep its own.

**1. Find the path.** A runner without a `checkout` lifecycle hook holds one canonical clone per repository at `<base-dir>/<repo-owner>/<repo>` and reuses it from session to session. With `--base-dir /workspace`, the repository `acme/api` belongs here:

```
/workspace/acme/api
```

**2. Clone the full history.** Leave out `--depth`; `--single-branch` is fine either way. When the runner fetches into a clone that has an `origin` remote, it never passes `--depth`, and setting `CLAUDE_RUNNER_FETCH_DEPTH` doesn't change that. A full clone makes each session download just the commits that are missing. A shallow clone can be costly: a session on a branch that forked before the clone's oldest commit pulls down that branch's entire history.

**3. Check the ref format.** If the runner is started with `--use-anthropic-git-proxy`, create the clone in git's `files` ref format. Ahead of each session the runner keeps `.git/refs/` but removes `.git/reftable/`, so a `reftable` clone would lose its refs.

**4. Deliver the clone.** Building it into the runner image at that path gives every fresh container a warm clone, and no disk is reused. The alternative is to point `--base-dir` at a persistent volume, on runners that you have pre-locked to one user's account with `--lock-to-account`, so the disk only ever serves that account. Pre-locked runners never pick up Claude Tag channel sessions, so the volume option is unavailable for runners that serve those sessions.